Members move first and the old tunnel is dismantled afterward. In Claude Enterprise, an administrator sets up a new MCP tunnel, gets the new connectors added, and asks members to switch to them. The old connectors are kept until the fourth step, which removes them. Stopping the old install, archiving the old tunnel, and deleting its credentials follow as steps five, six, and seven. This sequence is the replacement procedure for a tunnel with the banner "This is a beta tunnel".